**Detach Bundle (Claude Tag API, beta)**

Detach Bundle is the endpoint in Anthropic's beta Claude Tag API that detaches a Bundle from a Slack channel or a Slack workspace. It uses the `DELETE` method on the path of a Bundle Target, the object that represents the attachment, identified by `target_id`. A repeated detach returns 404.

```
DELETE /v1/organizations/claude_tag/bundles/{bundle_id}/targets/{target_id}
```